Scopes set what a parent-level API key can do in Claude centralized management (admin.claude.com, in beta on Enterprise plans). Compliance scopes, such as `read:compliance_activities`, give the key access to the Compliance API, provided the Compliance API switch is on. The group scopes `read:rbac_groups` and `write:rbac_groups` let it read or manage groups and their members. The scope `delete:compliance_user_data` allows permanent deletion of data in any organization under the parent, so the admin confirms such a key before it is created.